# Pattern: a lookup table with a status fallback (Python)

Clients of the Plugins API, which serves Claude Enterprise organizations, can classify errors in two layers. The first layer is `error.details.error_code`, and the second is the HTTP status. The Python function below takes a status and a parsed error body and covers five of the codes.

```python
BY_CODE = {
    "plugin_name_taken": "inspect details.plugin_id",
    "skill_name_taken": "inspect details.skill_name",
    "scan_pending": "retry after the scan finishes",
    "scan_failed": "choose another version",
    "unsupported_charset": "fix the Content-Type charset",
}

def next_step(status, body):
    details = body.get("error", {}).get("details") or {}
    code = details.get("error_code")
    return BY_CODE.get(code, f"handle as HTTP {status}")
```

Three entries share status 409. `plugin_name_taken` means that the marketplace already holds the plugin name, and `details.plugin_id` gives the holder. `skill_name_taken` means that a plugin in the library marketplace has a skill with the name of an organization skill, given in `details.skill_name`. `scan_pending` means that the version's `content_scan` reads `processing`, which is the case that waiting resolves.

Two entries share status 400. `scan_failed` means that the scan blocks the version from being served, and picking another version is one option. `unsupported_charset` occurs on an upload or a `validate_archive` request whose `Content-Type` header names a charset other than UTF-8, ISO-8859-1, or US-ASCII. Sending no charset is also valid.

The last line supplies the default. The set of codes is open and new ones might be added, so an unfamiliar code is handled the way its status is handled.